An analyst tool for a logistics company asks Claude hard scheduling questions, and answers can take a long time to begin. The developer built a counter that ticks up on a fixed timer so dispatchers feel something is happening. The number has no relation to how much reasoning Claude has done.

The Claude API can stream an estimated token count for thinking, a feature that is in beta. The developer turns it on by sending the beta header `thinking-token-count-2026-05-13` with a streaming request. The `thinking_delta` events, which normally deliver a thinking block's text, then gain a field named `estimated_tokens`. Driving the counter from that field shows how much Claude has thought so far. Claude Opus 5.6 and Claude Sonnet 5.6 send estimates under every `display` value, while other models send them under all values but `"summarized"`.